Before assigning an onboarding week, a technical lead at an architecture visualization firm asks how much Zoom material a new hire would have to read to put meetings into an Unreal project. One rough measure comes from the Unreal Reference Map, a file in the Zoom plugin for Claude, kept under `partner-built/zoom-plugin` in Anthropic's knowledge-work-plugins repository.

Its "Crawl Coverage Snapshot" recorded how many pages were captured: `6` docs pages for Zoom's Meeting SDK for Unreal and `1` API reference page. The count of one has an explanation, since the map describes that API reference as a "single consolidated mapping page". The lead can list it as one link, https://marketplacefront.zoom.us/sdk/meeting/unreal/MSDKUnrealSDKreferencedocs.html, next to the docs at https://developers.zoom.us/docs/meeting-sdk/unreal/. Both numbers are a snapshot of what that crawl captured.